Staff at a climbing gym use an agent on `claude-sonnet-5-6` to update membership records. Each tab the browser opens starts at `https://example.com/start` and quickly bounces to a dashboard. The developer added a wait so the code could report the final address.

For the `new_tab` member of the browser use tool (`browser_toolset_20260801`), the dashboard is the wrong address to report. The result's `browser_state` block, which lists the open tabs, should give the new tab's `url` as the address it was opened at, not one it redirects to afterward. With that value and the identifier `tab-2`, Claude gets `Created new tab with tab_id: tab-2, URL: https://example.com/start. It is now the current tab.`

The dashboard address shows up soon enough. Later results report whatever URL the tab has at that time, so the redirect target belongs in a subsequent `browser_state` block.